Amazon Bedrock (`bedrock-runtime`) takes the `interleaved-thinking-2025-05-14` beta inside the request body, as an entry in the `anthropic_beta` array:

```json
"anthropic_beta": ["interleaved-thinking-2025-05-14"]
```

The beta is what lets Claude think between tool calls under extended thinking, the deprecated `"enabled"` thinking type with a `budget_tokens` budget. It works on models such as Claude Opus 4.5 and Claude Haiku 4.5, and it has no effect on Claude Opus 4.6.